**Q: Our nightly job pushes standard settings and a Bundle to everything Claude Tag lists, then prunes old entries. How will group DMs react?**

They will reject all three steps. For a Slack group direct message, the Claude Tag API (beta, Claude Enterprise organizations only) returns `400` when an update carries settings, `400` when you attach a Claude Tag Bundle, and `400` when you try to remove it. The removal error has no `error_code`, and the right handling is to skip that entry. One change does go through: if a person attached a Bundle to the group direct message, you're allowed to detach it. No field marks these conversations, but the rejected change's error message does.